**Q: A colleague at another agency mentioned a "Claude Code" category on the Config page. I don't see it. And do those settings cover only the terminal tool?**

While Claude Code is in early access, that section of the Claude for Government **Config** page appears only once your agency has access, which would explain its absence.

As for reach, Claude for Government delivers the Claude Code settings to the command-line tool after a member signs in. In Claude Desktop 2.9939.2 or later, they can also reach Code sessions, meaning Claude Code used inside Claude Desktop. A few of them, such as **Sideloaded plugins** and **Maximum Claude Code version**, apply to the command-line tool only.